**Q: Our internal wrapper reaches Claude three ways: the Messages API, the OpenAI SDK compatibility endpoint, and Managed Agents. It would be lovely to have one shared thinking setting for all three. Doable?**

One setting won't carry across, so branch per route. On the Messages API, `thinking` with `type: "adaptive"` lets Claude determine whether and how much to think, on models that support that type. Through OpenAI SDK compatibility, the same `"adaptive"` value returns a 400 error, and that endpoint's documentation lists the values it does take.

Claude Managed Agents leaves nothing for the wrapper to pass, since an agent has no `thinking` field. Managed Agents applies adaptive thinking itself, except on Claude 4.5 models, where it uses extended thinking (thinking against a token budget) with a fixed budget that you can't change.